For the QuickBooks profit-and-loss report, the QuickBooks report traps file in Anthropic's Small Business plugin specifies where each figure may be read. Income, expenses and COGS (cost of goods sold) are taken from the report rows or from `monthlyBreakdown`, which is also correct. On the top-level summary, `totalExpenses`, `grossProfit` and `grossProfitMargin` are treated as unset. The only summary fields a skill may read are `netIncome` and `totalIncome`.